Three scripts at a county library tag old catalog records by subject, and they share a counter file in which each one subtracts its own calls to guess how much allowance is left. The guess drifts whenever a script dies mid-run. All three use the OpenAI Python SDK to trial `claude-sonnet-5-6` on the Claude API.

The server already reports that figure. Through Anthropic's OpenAI SDK compatibility layer (an official OpenAI SDK with its base URL set to `https://api.anthropic.com/v1/`), two OpenAI-style response headers are fully supported: `x-ratelimit-remaining-requests` for the requests still available and `x-ratelimit-remaining-tokens` for the tokens still available.

```python
def capacity_left(headers):  # headers: the response's header mapping
    return (
        headers["x-ratelimit-remaining-requests"],
        headers["x-ratelimit-remaining-tokens"],
    )
```

These values track Anthropic's standard rate limits for `/v1/messages`. The layer is intended chiefly for testing and comparing models, so a permanent tagging job is better built on the native Claude API.